A contributor was about to give a talk at a legal technology meetup on behalf of an open-source project, and she assumed the project's conduct rules stopped at the edge of its website. For Anthropic's GitHub repository anthropics/claude-for-legal, that assumption is wrong. Its Code of Conduct, kept in CODE_OF_CONDUCT.md, has two areas of reach. It applies to all project spaces, which include issues, pull requests, discussions and any other communication channels associated with the project. It also applies "when an individual is representing the project in public spaces." Since she would be speaking for the project in front of an audience, the same expected and unacceptable behaviors govern her talk as govern a comment she leaves on a pull request.